# Code review: a shared launch script for Claude Code

The author wants every teammate to get the same Opus version for a benchmark run, plus a helper for starting Sonnet 4.6.

```bash
export ANTHROPIC_BASE_URL="https://gateway.example.com"
claude --model opus

# Sonnet 4.6 helper
claude --model sonnet
```

**Comment 1, on `--model opus`.** `opus` is an alias, and Claude Code aliases update over time, so this line doesn't hold a version. Pin it with the full name:

```bash
claude --model claude-opus-5-5
```

Alternatively, keep the alias and set its environment variable, `ANTHROPIC_DEFAULT_OPUS_MODEL`.

**Comment 2, on portability.** Claude Code accepts either an alias or a model name, but names take a different form on each provider. A full model name is the Anthropic API format. Teammates on Amazon Bedrock supply an inference profile ID or ARN, those on Microsoft Foundry supply a deployment name, and those on Google Cloud's Agent Platform supply a version name.

**Comment 3, on `ANTHROPIC_BASE_URL`.** This variable changes where requests are sent. Confirm that the whole team means to send traffic to that address before exporting it in a shared script.

**Comment 4, on the Sonnet helper.** The `sonnet` alias gives Sonnet 5.6 on the Anthropic API, so the helper doesn't match its comment. Anthropic removed Sonnet 4.6 from the model list for Pro, Max, and Ultra plans on December 17, 2026. Users on those plans who can't pick it with `/model` can start a session this way:

```bash
claude --model claude-sonnet-4-6
```